A typo in a domain such as `abc123.tunnel.anthropic.com` is an error that a person has to catch when preparing a Claude Enterprise MCP tunnel, because the setup component is unable to detect an incorrect domain. The check falls to an Owner, who views the tunnel's page in claude.ai and matches its tunnel ID and domain against the engineer's configuration file: `values.yaml` for Helm, or `.env` for Docker Compose.